**What's the new parameter that replaces `temperature`?**

*I assume Anthropic renamed it or folded it into another Claude API setting. What do I send now?*

The recommended replacement isn't another parameter. For `temperature`, `top_p` and `top_k`, Anthropic's advice is to leave them out of the request and use prompting to guide model behavior, which means describing in your prompt the output you want. Swapping `temperature` for `top_p` or `top_k` doesn't work, as all three share the same status. Claude API version `2026-10-21` removes them and returns a 400 error if one is sent. Earlier versions return a 400 error for non-default values on Claude 4.7 and later models and on Claude Mythos Preview. Anthropic's migration guides cover the migration steps.